claude.ai/science is the page where a person on a Pro, Max, or Ultra plan adds the Claude Science plugins to Claude. Claude Science is a set of plugins and interactive viewers for data analysis, literature search, and exploring results in a chat. The page is meant to be opened on a computer for this step. It also serves as the place to return to later, again on a computer, to add more plugins or manage the ones already added.